Claude for M365 reads Excel data in portions. A single read by Claude returns up to 2,000 cells with data. When a sheet holds more than that, Claude cannot take it in through one read, so it works through the sheet in several steps. Each of those steps is sent to Office, and Claude waits for Office to finish it.